**Q: There seem to be three "read-only" things in Claude Tag: a mode, a label in claude.ai, and a JSON field on domain entries. Does the field track either of the others?**

It tracks neither. The `read_only` field that the Claude Tag API (beta, Claude Enterprise organizations only) returns on a Bundle's domain entry is unrelated to Claude Tag read-only mode and to the **Read-only** label in claude.ai.

The field is `true` when the entry has a setting that the API can't set, such as a condition, its own priority, or an approval requirement. An update or delete then returns `400` with `domain_read_only`. The claude.ai label describes something else: the entry's allowed methods. To decide whether your code can modify an entry, check the field (`readOnly` in Java and PHP, `ReadOnly` in C# and Go), not the label.